`isinstance` checks on `block.input` are the first step before a Python manual loop runs a streamed Claude API tool call. The SDK's tolerant parser can return a silently truncated or mistyped input, for example at an unescaped inner quote. If the types are wrong, the loop skips the tool and answers with an error `tool_result` that wraps the arguments under `INVALID_JSON`.

```python
import json

for block in tool_uses:
    args = block.input
    if not (isinstance(args, dict) and isinstance(args.get("path"), str)
            and isinstance(args.get("contents"), str)):
        tool_results.append({"type": "tool_result", "tool_use_id": block.id, "is_error": True,
                             "content": json.dumps({"INVALID_JSON": json.dumps(args)})})
        continue
```